A developer who wants Zoom video inside a Unity scene faces three jobs: bringing the Zoom Video SDK wrapper into the project, creating a custom in-scene video interaction experience, and connecting session lifecycle events and participant events to the game loop and user interface. Guidance for those jobs is collected in the Unity Video SDK platform skill. That skill ships with the Zoom plugin, a partner-built Claude plugin found in the GitHub repository anthropics/knowledge-work-plugins.